`anthropic-fast-input-tokens-limit` is a Claude API response header giving the maximum number of fast mode input tokens per minute. Two companions describe the same limit: `anthropic-fast-input-tokens-remaining` holds the fast mode input tokens still left, and `anthropic-fast-input-tokens-reset` holds the time when the fast mode input token limit resets. All three concern the dedicated rate limit of fast mode, the premium option enabled in the Messages API with `speed: "fast"`. That limit is separate from standard rate limits, and exceeding it returns a `429` error.